If a significant share of production traffic runs one specialist agent followed by a second, Anthropic treats the two as a tightly coupled pair and a candidate to become one domain agent. The broader signs are specialists that feed on each other's output, work with the same data, or are frequently invoked together. Anthropic says a small end-to-end eval should exist beforehand, and that folding should follow shared context, most-used subagents first. This merging of domain subagents is one of three routes to a single agent loop in Anthropic's October 2026 guidance, beside calling subagents as tools and replacing them with skills and tools.